Facing a draft demand letter with a dozen legal citations and only an hour to check them, an in-house counsel at a furniture maker needs to decide which ones to look at first. The cease-desist skill in Anthropic's ip-legal plugin (claude-for-legal repository) answers this with source-attribution tags, short labels that show where each citation came from. It tells Claude to preserve them:

- `[Westlaw]`
- `[CourtListener]`
- `[Descrybe]`
- `[user provided]`
- `[model knowledge — verify]`
- `[web search — verify]`

Citations whose tags are flagged `verify` get checked first, so she starts with those marked `[model knowledge — verify]` and `[web search — verify]`. The other tags do not excuse a cite from checking, since the skill says each one must be verified as good law on a legal research platform before sending.